**First TypeScript release with tunnels for MCP**

A developer checking whether an installed copy of Anthropic's TypeScript SDK can work with tunnels for the Model Context Protocol (MCP) should compare its version with the release of 2026-07-16. Anything older than that release predates the support. The feature is called MCP Tunnels, and the version that added it was 0.112.0. It was still labeled beta on 2026-09-30, in version 0.130.0.